**Claude Code VS Code extension: additions in 2.1.275**

The Claude Code VS Code extension received four additions in version 2.1.275 (September 17, 2026). The proposed-change diff tab got accept and reject buttons under each change, so an edit could be reviewed change by change. The Memory dialog let users view, edit and delete a saved memory inside it. An attached image could be sent without typing any text. The MCP servers dialog showed a Retry link when the server list failed to load.